One set of tools for engineers and business teams alike, with access to company data governed in a single place, was half of the reason World Wide Technology (WWT) chose Claude. Engineers got a software-building agent in Claude Code, while sellers, sales operations and other teams got an agent for their own jobs in Claude. The other half, Anthropic's case study says, was Claude's ability to handle agentic work, meaning tasks carried through many steps.